PaidSync.ai's ad-copy-writer skill, included in the Google Ads and Meta Ads Skills plugin in the Claude marketplace, both reviews existing ad copy and writes new copy. The listing says the copy fits each platform's limits and is built from two things: what already wins in the account and what people actually search. Formats it covers include responsive search ads on Google and Microsoft, as well as Meta ads.